**Two requirements when a plugin runs from a protected marketplace directory**

Running a Claude Code plugin from an administrator-only marketplace directory shifts some work to whoever deploys it. Any Node.js packages that the plugin depends on have to be installed by that person, in the plugin's own folder within the marketplace directory. Registration can also fail: Claude Code refuses a marketplace directory that is missing from the organization's list when marketplaces are restricted. That list is the `strictKnownMarketplaces` setting, and the directory must be added to it.